A pptx or docx attached to an eval trace shows up in the claude-api skill's full report viewer as a download chip, the treatment for `file` and whatever else has no dedicated display. A `<pre>` block holds `text` and `json`, the browser's own viewer opens `pdf`, a sandboxed iframe with scrolling contains `html`, and `svg` and `image` are drawn inline. All of them can be collapsed with Hide/Show. The value that selects among these displays is the attachment's `kind`.